A refusal in openshell-policy is what the dispatcher does to a Claude Managed Agents session covered by a stop, and it carries a cost at the Managed Agents API. The poller asks for a graceful stop of the refused session's work item, but no worker remains to finish it, so the item stays in `stopping`. The session itself stays parked on the tool call it was refused on. In the project's testing, nothing queued the session again within nine minutes.